**After a `credential_already_exists` 409 from the Claude Tag API, should I always delete the old credential and create mine fresh?**

Only when the types differ. The error means that the Bundle already has a credential with your hosts and path prefixes, identified in `error.details.credential_id`. Read it first, since it might hold someone else's secret that you can't restore. If yours should replace it, the Claude Tag API (beta, Claude Enterprise only) gives you two paths:

- **Same type:** update the existing credential with your secret and settings, sending `null` for each unused optional field. If you were updating a different credential, you can delete that one.
- **Different type:** delete the existing credential and resend your request. The deletion can't be undone, and the resent request can still fail with another error.